Some merchant questions call for complex chains of reasoning that would normally need technical expertise. In Sidekick, the commerce assistant that Shopify built for its merchants, an Anthropic model orchestrates those chains. When Anthropic published its customer case study on Shopify, the model doing that work in Sidekick was Claude Sonnet 4.5.